**Reporting a runner's exit as a host drain**

A Claude Code self-hosted runner can tell the server that its exit was a host drain, a report used for telemetry and nothing else. The runner does so on one condition: a designated marker file must exist when the SIGTERM drain happens. Version 2.1.271 introduced the way to designate that file, which is to start the runner as `claude self-hosted-runner --drain-marker-file <path>`.